**The `reply` tool of the Claude Code Telegram plugin**

`reply` is the tool that Anthropic's Telegram plugin gives the assistant for sending to a chat. It takes `chat_id` and `text`, plus two optional arguments: `reply_to`, a message ID used for native threading, and `files`, absolute paths for attachments. Text is auto-chunked, and files follow it as separate messages. Images in `.jpg`, `.png`, `.gif` or `.webp` format send as photos with inline preview, and other types send as documents, up to 50MB each. The tool returns the sent message ID(s).